No prospect file may be left unread when Claude finishes its turn. If a subagent call fails with an error, gets refused at the concurrent-subagent limit, or is still missing its result when the turn would otherwise end, the main Claude session extracts that file's accounts itself, following the per-account schema the subagents use. This rule backs up the per-file `claude-for-financial-advisors:statement-extract` dispatch in Step 2 of prospect-intake, a skill in Anthropic's Claude for Financial Advisors plugin.